**A tool call wanted my answer, yet no idle webhook came**

*Odd one. In a Claude Managed Agents session with a workflow run open, a tool call sat waiting for me, and the session never went idle. Bug?*

That is expected behavior. Going idle is not the only way a session in Claude Managed Agents (beta) waits for input. In two situations a tool call can wait for your answer while the status stays `running`:

- workflow runs are open
- the session uses async tools

The `session.status_idled` webhook fires when a session goes idle, so a handler that reacts only to it will overlook these calls. Answer each call when its event arrives, without waiting for the status to change.